ZDR, short for zero data retention, is not available for Claude Managed Agents scheduled deployments (beta), which start agent sessions on a cron schedule. There is a single exception: self-hosted Managed Agents under Legacy ZDR. Sessions are stateful resources, and the transcript of each one persists until you delete it.